Claude Sonnet 5.6 takes formatting instructions very seriously and adheres to them closely. A prompt line such as "DO NOT use ordered lists (1. ...) or unordered lists (*)" therefore works against a developer who wants lists in the output. When lists are desired from this model, remove the rules against them from the prompt.